Sofia's server already attaches an ordering key to every response from her bookshop cart tool. On the widget side she is stuck: she doesn't know when her code, running inside Claude, gets to see that key.

In the MCP App supersession pattern, the host delivers it. Shortly after `connect()` resolves, the host sends the tool result that mounted the widget through the `toolresult` event of the `@modelcontextprotocol/ext-apps` SDK. The widget opens a `BroadcastChannel` and broadcasts its election key, provided the event carries one. In this TypeScript listener, `app` is her `App` instance and `announce()` is her own function that broadcasts the key:

```ts
type CartResult = { items?: string[]; createdAt?: number; seq?: number };
let orderKey: number | undefined;
let seq: number | undefined;

app.addEventListener("toolresult", (params) => {
  const sc = params.structuredContent as CartResult | undefined;
  if (sc && Number.isFinite(sc.createdAt)) {
    orderKey = sc.createdAt;
    seq = Number.isFinite(sc.seq) ? sc.seq : undefined;
    announce();
  }
});

await app.connect();
```

When the event has no key, this listener never announces, and the widget stays live after a newer copy appears.